Hana runs a small newsletter and uses a Python script to get draft greetings from Claude Code. Her output is cluttered, because `print(message)` shows whole message objects when she wants only the words that Claude wrote.

The Claude Agent SDK for Python supplies two classes for filtering what its `query()` function returns. `AssistantMessage` identifies a message from Claude, and `TextBlock` identifies a piece of text within that message's content. Both are imported from `claude_agent_sdk`. Hana checks the type of each message, loops over `message.content`, and prints `block.text` for the text blocks only:

```python
import anyio
from claude_agent_sdk import query, AssistantMessage, TextBlock

async def main():
    async for message in query(prompt="Hello Claude"):
        if isinstance(message, AssistantMessage):
            for block in message.content:
                if isinstance(block, TextBlock):
                    print(block.text)

anyio.run(main)
```

Messages and blocks of any other type are skipped.